Under "Formula Best Practices", Task 2 of Anthropic's initiating-coverage skill tells Claude how the Excel financial model should calculate. All numbers should flow from assumptions, so that changing an assumption updates the entire model. Circular references are not allowed. Key cells use named ranges, formulas are kept simple and auditable, and complex calculations have comments added to them.